"Give Priya 750 dollars a month," reads the request to a biotech lab's admin tool for Claude Enterprise. The developer is about to send the number `750` and stops to check the unit.

On the Spend Limits API, every monetary value is a decimal string in minor units, such as cents. A $750 cap in USD is therefore the string `"75000"`, and `"750"` would mean $7.50. With the Python SDK and an Enterprise Admin API key holding `write:spend_limits`:

```python
import anthropic

client = anthropic.Anthropic()

spend_limit = client.beta.organization.spend_limits.set(
    scope={"type": "user", "user_id": "user_01AbCdEfGh"}, amount="75000"
)
```

The Usage and Cost Analytics API follows the same convention, so spend figures read from its cost endpoint are also strings in minor units. The Spend Limits API exists for Claude Enterprise organizations only, not for Claude Platform (Claude Console) organizations.